Text that exists only in a Go variable has no path to borrow a name from. In the Anthropic Go SDK, a reader lacking `Filename()`, `Name()` and `ContentType()` methods is uploaded with an empty name and the type `application/octet-stream`. Both labels can be assigned in one step by passing the reader, then the name, then the content type to the `anthropic.File()` helper before uploading to the Claude API.

```go
payload := `{"status": "done"}`
meta, err := client.Files.Upload(context.TODO(), anthropic.FileUploadParams{
	File: anthropic.File(strings.NewReader(payload), "status.json", "application/json"),
})
if err != nil {
	panic(err)
}
fmt.Println(meta.ID)
```